**Keeping account context attached across calls**

A rep who prepares for sales calls often will want account context, instructions and memory to stay attached to the work. Claude Cowork handles this through the folder that already holds the deal files and prep sheets, known as the working folder. The way to keep those three things attached is to create a project from that folder.